Indented JSON is what the Anthropic CLI (`ant`) uses as its default output for Claude API responses; that mode is called `auto`. Six alternatives exist: `json`, `jsonl`, `yaml`, `pretty`, `raw`, and `explore`, an interactive terminal interface that list and retrieve commands (plus `stream`, before version 2.17.0) open at a terminal when no format is given. To read an agent as YAML, for example, select that form with the global `--format` flag:

```sh
ant beta:agents retrieve --agent-id agent_01... --format yaml
```